**Decision guide: where each setting and call belongs in a Java app on Claude Managed Agents**

These questions help place a piece of configuration or an API call when working with the beta Managed Agents resources in the Anthropic Java SDK.

**Is it the model, system prompt or tools?** Put it on the agent, the persistent object that sessions refer to. If only one session needs different values, use the `agent_with_overrides` form of that session's `agent` parameter. The override lasts for that session alone.

**Is it a network setting?** Put it on the cloud environment. Limited networking is a `BetaLimitedNetworkParams` object handed to `BetaCloudConfigParams.builder().networking(...)`, with boolean options for package managers and MCP servers:

```java
var environment = client.beta().environments().create(EnvironmentCreateParams.builder()
    .name("my-dev-env")
    .config(BetaCloudConfigParams.builder()
        .networking(BetaLimitedNetworkParams.builder()
            .allowPackageManagers(true)
            .allowMcpServers(true)
            .build())
        .build())
    .build());
```

**Does the call create or update an agent or environment?** That is control-plane work, and in the recommended arrangement the `ant` CLI handles it, syncing version-controlled files with `ant apply`. Java creation code like the block above is for situations where provisioning has to happen programmatically.

**Does the call start a session?** That is data-plane work, and it belongs to the application, which passes the agent ID it stored earlier.

**Does the code run once per incoming request?** Then it should not contain `client.beta().agents().create`. A production system that creates agents in code makes that call during setup.